**Should my Managed Agents workflow loop execute every custom tool call the moment it shows up on the stream?**

Only the permitted ones. A custom tool is one your client runs with its own code, and Claude Managed Agents (beta) requests it with an `agent.custom_tool_use` event. Run and answer the call on arrival when `event.evaluated_permission` is `"allow"`. The tool's name is in `event.name` and its arguments are in `event.input`. In Python:

```python
for event in stream:
    match event.type:
        case "agent.custom_tool_use" if event.evaluated_permission == "allow":
            result = call_tool(event.name, event.input)
```

You write `call_tool()` yourself: it runs the tool and returns the result as text, which you send back in a `user.custom_tool_result` event. A call whose permission is `ask` is paused for confirmation and needs a separate branch.